# Troubleshooting: Claude Code edits an added directory but ignores its CLAUDE.md

**Symptom.** You gave Claude Code access to a sibling package such as `packages/shared/`. Claude opens and changes files there without trouble, yet the instructions in that package's CLAUDE.md and its `.claude/rules/` files have no effect.

**Cause.** File access and instruction loading are separate. The `additionalDirectories` setting, the `--add-dir` flag and the `/add-dir` command all let Claude read and edit the directory's files. What else loads from the directory, namely CLAUDE.md, rules files and skills, depends on which method you used.

**If you used `--add-dir` or `/add-dir`.** The directory's skills load, but its CLAUDE.md and rules files load only when the `CLAUDE_CODE_ADDITIONAL_DIRECTORIES_CLAUDE_MD` environment variable is set. Start the session like this:

```bash
CLAUDE_CODE_ADDITIONAL_DIRECTORIES_CLAUDE_MD=1 claude --add-dir ../shared
```

The variable covers directories added with the `/add-dir` command as well.

**If you used the `additionalDirectories` setting.** CLAUDE.md and `.claude/rules/` files do not load from directories in that list, and setting the environment variable does not change this. To get those instructions into the session, add the directory with `--add-dir` or `/add-dir` and set the variable.

**Related symptom: the directory's skills are missing.** A directory listed in `additionalDirectories` contributes its skills only when the setting is in `.claude/settings.local.json` and you run Claude Code v2.1.349 or later. Check both the file that holds the setting and your version. Adding the directory with `--add-dir` or `/add-dir` also loads its skills.